**We're on GitLab, and Code Review seems to be GitHub-only. Can Claude still review every merge request for us?**

Yes, by running Claude in your own CI. Code Review does require repositories hosted on GitHub, but Claude can also review from a GitLab CI/CD pipeline, or from GitHub Actions for teams on GitHub. In this setup, your pipeline's events start the review, for example each merge request on GitLab or each pull request on GitHub. The job executes on your own CI runners. Anyone who has a Claude API key or cloud provider credentials can use this option on either code host.